The manager of a customer support team reads a roundup of her team's Slack channels over morning coffee. She has a few minutes, and she worries that a busy channel will turn into a page of retold chatter.

The channel-digest command in the partner-built Slack plugin, part of the GitHub repository anthropics/knowledge-work-plugins, sets limits on both content and length. For each channel, it tells Claude to summarize the key activity, which it defines as main topics, decisions, questions and notable messages. It also tells Claude to keep each channel's summary to 3-5 bullet points maximum and to focus on what is actionable or noteworthy.

The cap is counted per channel, so her busiest escalation channel is held to the same maximum as a slower one. To use it, she passes the command her channel names as a comma-separated list.